A lawyer working alone or in a small firm without hierarchy has no approval chain to describe. Such a user is asked "when do you call in outside counsel or a colleague for a second opinion" instead of "who approves above your threshold," and "what do you always double-check before shipping" replaces the question on what the GC (general counsel) asks in every review. Escalation is recorded as consulting, not routing for approval, and escalation-chain questions are dropped. These reframings come from the `cold-start-interview` skill of the product-legal plugin in Anthropic's anthropics/claude-for-legal repository.